**Why a mod's hook is skipped or its tree doesn't appear**

A skipped hook or an undrawn interface in a Claude Code mod (a plugin that registers hooks) can mean a limit was crossed. Running past a time limit causes Claude Code to skip that hook. Output goes missing when the tree of elements from a `ui.render` hook exceeds one of four limits: nesting, elements, `Raster` cells, or `Image` bytes. Both outcomes come from the time and size limits that govern mod hooks and mods API calls.